**Q: We just picked up a rush matter and haven't logged it in the litigation-legal plugin yet. I can have the brief skill draft now and do the setup afterward, right?**

No. The brief-section-drafter skill in Anthropic's claude-for-legal repository has a conflicts gate that it calls unbypassable. Before drafting, it tells Claude to look for the matter slug, the name the matter is logged under, in this file:

```
~/.claude/plugins/config/claude-for-legal/litigation-legal/matters/_log.yaml
```

If the matter isn't there, Claude is told to refuse and direct you to run `/litigation-legal:matter-intake` first. The scripted refusal includes the line "I won't draft substantive work product on a matter that hasn't been intaken — the conflicts check is the gate."